**Our logger strips thinking blocks before storing history. Will that break the credit?**

*We rebuild the retry from stored history after a Claude refusal, and the stored copy drops thinking blocks and sometimes an unused tool.*

It conflicts with the matching rule. Fallback credit, in beta on the Messages API, hands you a token with a refusal so that a retry on another model is billed as if the conversation had been on that model from the start. A retry that redeems the token must repeat the refused request's prompt, tools, and thinking blocks exactly. History with thinking blocks removed, or a tool list with an entry missing, no longer repeats them. Keep the original request in memory and resend it to a permitted fallback model within 5 minutes. By default, a token that fails returns a 400 error.